**When pr-review-crew requires two approvals**

Two approvals are required whenever a pull request touches a critical area according to GitHub's own list of changed files, with old file names counted as well as new ones. In Anthropic's pr-review-crew quickstart, the number needed comes from the crew's mark, a check run named `review-crew / mark`, for the pull request's current head. Until that head carries a mark, the approval check, `review-crew / people`, stays waiting.